**Changing metadata at the level of a whole TestDino manual run**

Some edits in TestDino apply to a manual execution run itself and not to a single test case within it. Setting up a new run, as in the request "create a manual run for sprint MS-12", falls in this group, and so does altering an existing run's metadata. For such run-level work, the TestDino plugin's `testdino-manual-runs` skill directs Claude to one of two tools:

```text
create_manual_run
update_manual_run
```